Wei keeps two Claude Code sessions open, one for the backend and one for the mobile client, and copies notes between the terminals by hand. He wants his mod to pass those notes along.

The mods API has `$.session.send({ to, text })` for this. It sends a plain-text message and makes the same delivery as the SendMessage tool. The `to` value depends on the recipient:

- For another of his own sessions, pass `{ sessionId }`.
- For one of this session's subagents, or a teammate in its agent team, pass `{ agentId }` with an id from `$.agent.list()`.
- To answer the sender of a message he received, pass the string address that message came from.

In a command hook where he types the other session's id after the command name:

```javascript
await $.session.send({ to: { sessionId: e.args }, text: 'Status? One line.' })
```